**Self-test: true or false on Claude Managed Agents async tools**

All five statements concern the client of a Claude Managed Agents session created with async tools, which let the agent go on working and reply to messages while tool calls run.

**1. A call that needs the client's answer always puts the session into idle.**
False. The session holds its `running` status whenever something else can still make progress, so `session.status_idle` (or the `session.status_idled` webhook) may never fire for that call. The arrival of the tool-use event is the moment to respond.

**2. Calls must be answered in the order they arrived.**
False. Any order is valid, and answers can go out during `running`. Collecting further calls before replying is risky, since the server may keep a call back until others have their answers.

**3. In a chat app, a message typed during an open call should be queued until the call finishes.**
False. Send it immediately with `events.send`. Collect the user's typing somewhere other than the loop that reads the event stream.

**4. Async tools leave the rule for exiting the stream loop unchanged.**
True. That rule is the idle-break gate. An idle at `requires_action` means the client keeps reading, and any other idle means it stops.

**5. The "Reference: Custom Tool Loop" sample for Python and TypeScript can be reused as it stands for a tool that sends invoices.**
False. The sample does work with async tools, but it stores nothing about which calls were started or answered. Sending an invoice twice is harmful, so add that record. Only tools that are safe to repeat can do without it.